A marketing planner at a software startup is deciding whether to schedule product launches on her own calendar or around her AI provider's releases. Replit, the software creation platform built on Claude, shows the second approach. According to Anthropic's case study, the pace of new Anthropic models has shaped Replit's product cadence: each new release becomes the foundation for a new version of Replit's agent, often shipped the same day. Michele Catasta, President and Head of AI at Replit, said of early research previews, "It feels like receiving a shiny toy at Christmas." He called discovering a model's capabilities the most exciting window before the grind to launch, and added: "The moment Anthropic launched the new model, we launched our new agent the same day. There was an incredible marketing pop."